Looking through network logs, an IT administrator named Bashir saw a developer's Claude Code traffic still going to `api.anthropic.com`, although the team had supposedly moved to its AWS account. The laptop had valid AWS credentials, which made it puzzling.

Claude Platform on AWS, the Anthropic-operated Claude API with AWS authentication and billing, is opt-in even when AWS credentials are present. Requests that still reach `api.anthropic.com` likely mean that `CLAUDE_CODE_USE_ANTHROPIC_AWS` is unset, or holds a value that doesn't parse as truthy. The fix is to set it to `1`:

```bash
export CLAUDE_CODE_USE_ANTHROPIC_AWS=1
```

The developer then runs `/status` in Claude Code to confirm the resolved provider. Bashir should also look for leftovers from other providers: `CLAUDE_CODE_USE_BEDROCK` (Amazon Bedrock) and `CLAUDE_CODE_USE_FOUNDRY` (Microsoft Foundry) take precedence over Claude Platform on AWS when set, so they need to be unset.